Nadia, who runs IT for a film post-production house, wants a weekly count of Cowork activity per editor. She left every content option off to keep log volume small, and she wonders whether names and folder details vanish as a result.

They don't depend on those options. In Cowork monitoring, the OpenTelemetry export for Team and Enterprise plans, event metadata includes `workspace.host_paths` and, on first-party deployments, `user.email`. Neither content setting controls these fields: not the **Content capture** checkboxes in **Organization settings > Data and privacy**, and not the `otlpContentCapture` managed configuration key deployed to devices. Those settings choose content such as prompt text, response text, and tool inputs. Her studio is on a first-party deployment, so she groups events by `user.email` in her collector's data. Clearing every checkbox would not remove either field.